# How to Read a Vault Credential with the Anthropic Terraform Provider

The Anthropic Terraform provider manages an Anthropic organization and Claude Managed Agents resources as code. It is in public beta, so breaking changes may require updates to a configuration. Its `anthropic_beta_vault_credential` data source reads a credential stored in a vault, and sensitive fields are never returned in responses.

**Step 1: declare the provider.** Its only official source address is `anthropics/anthropic`, and `terraform init` installs it from the Terraform Registry.

**Step 2: identify the credential.** Two String arguments are required. `vault_id` identifies the vault that contains the credential, and `credential_id` is the unique identifier of the credential to retrieve.

```hcl
terraform {
  required_providers {
    anthropic = {
      source = "anthropics/anthropic"
    }
  }
}

variable "vault_id" {
  type = string
}

variable "credential_id" {
  type = string
}

data "anthropic_beta_vault_credential" "example" {
  vault_id      = var.vault_id
  credential_id = var.credential_id
}

output "credential_name" {
  value = data.anthropic_beta_vault_credential.example.display_name
}
```

**Step 3: add beta header values if needed.** The single optional argument is `betas`, a List of String. Its values go into the `anthropic-beta` header in addition to `managed-agents-2026-04-01`, which is always sent, and in addition to the `betas` set on the provider. The configuration above omits the argument and still sends `managed-agents-2026-04-01`.

**Step 4: use the results.** Seven read-only attributes sit at the top level:

- `id` is the credential's unique identifier.
- `display_name` is its human-readable name.
- `metadata` is a Map of String holding arbitrary key-value metadata.
- `auth` is the authentication configuration.
- `created_at` and `updated_at` are timestamps in RFC 3339 format.
- `archived_at` tells when the credential was archived and is null if it has not been.